**Ruby upgrade checklist: any constants dropped from the platform clients?**

*I maintain a Ruby app that reaches Claude through both the Bedrock client and the Vertex client. Before moving to the SDK release for API version `2026-10-21`, I'd like to know which constants to search for.*

Search for `DEFAULT_VERSION`. The Claude API Ruby SDK version that uses `2026-10-21` removes it from both of those clients, so these two names no longer exist:

```ruby
Anthropic::VertexClient::DEFAULT_VERSION
Anthropic::BedrockClient::DEFAULT_VERSION
```

Take out any reference to either one, including references in logging and tests, as part of the same upgrade. If your repository also holds Go code, note that the Go SDK makes a parallel change by removing `vertex.DefaultVersion` and `bedrock.DefaultVersion`.